**Questions and answers on how a playground is coded and styled**

These answers describe the conventions of the `playground` skill in Anthropic's claude-plugins-official repository, which builds playgrounds: single HTML files that combine controls, a live preview and a generated prompt.

*Where are a playground's values kept?* They live in a single object named `state`. All controls write to it, and all renders read from it.

*What happens when a control changes?* The control calls `updateAll()`, which refreshes the visual and then rebuilds the prompt text:

```javascript
function updateAll() {
  renderPreview(); // update the visual
  updatePrompt();  // rebuild the prompt text
}
```

*How does the prompt avoid repeating defaults?* In the skill's example, `updatePrompt()` starts with an empty `parts` array and adds a value only if it differs from the matching entry in `DEFAULTS`:

```javascript
if (state.borderRadius !== DEFAULTS.borderRadius) {
  parts.push(`border-radius of ${state.borderRadius}px`);
}
```

The function ends by joining the collected parts into a sentence.

*Does the prompt contain only numbers?* No. The pattern uses qualitative language alongside numbers. The example code converts a shadow blur value into the phrase "a pronounced shadow" or "a subtle shadow", depending on its size.

*How should the page look?* The skill specifies a dark theme and minimal chrome. The UI uses a system font, while code and values use monospace.

*What if a topic needs many controls?* Showing too many at once is listed as a mistake. Controls should be grouped by concern, with the advanced ones hidden in a collapsible section.